Podcast show notes are short, but a media company also wants full chapter-by-chapter write-ups of three-hour episodes. Those write-ups sometimes end early because the answer hit its length cap or took too long, and the developer wants to pick up the same answer again.

Resumable Messages (beta) on the Claude Messages API covers this. When a request enables it, a stream that reaches `max_tokens` or the server timeout ends with a stop reason. The place to look next is the `message_delta` event, which comes near the end of a stream and carries `stop_reason`. If that event has a resumption token, the stream can be resumed.

The code should check that the token is present before trying to resume. It also needs an error path, because in some cases the server timeout ends in a `timeout_error` instead of a stop reason.